The roles for linking a cloud account in Anthropic's Verification Portal come in two sets. On the Anthropic side, you need Admin in the Claude Console, or Owner or Primary Owner on a Claude Team or Claude Enterprise plan, and you need it in every organization that's linked to yours in the portal. On the cloud side, the link needs an AWS account admin, a Google Cloud project owner, or an Azure directory admin and subscription owner.